# Troubleshooting: an MCP SDK's triage numbers look wrong

**Applies to:** maintainers of Model Context Protocol (MCP) SDK repositories, which must use the standard issue triage labels.

**Symptom 1: triage response time is long although maintainers reply quickly.**
The metric runs from the creation of an issue to its first label. A comment without a label does not stop the clock. Label the issue as soon as you have looked at it.

**Symptom 2: issues stay unlabeled because nobody has a fix yet.**
The team is treating triage as resolution. Under the MCP SDK tier requirements, triaging an issue consists of labeling it and determining whether it is valid. Fixing it is separate work.

**Symptom 3: critical bug resolution time seems to ignore serious reports, or keeps growing after a fix.**
A critical bug is an issue labeled `P0`, and the metric runs from the `P0` label to the close of the issue. An issue labeled `P1` is not part of it, and a fixed `P0` issue that remains open is still accumulating time. Close it once it is resolved.

**What is at risk if the backlog is neglected.**
An SDK may be relegated to a lower tier when issues remain unaddressed for two months. Tier 1 SDKs face one further ground that has nothing to do with the issue tracker: consistently failing to surface specification deprecations as the Tier 1 SDK Obligations require. In either case the SDK Working Group makes the decision and records it together with the rationale.